Before an IP practice profile setting is overwritten, the user should see its present value, supply the replacement, hear what the edit changes downstream, and confirm. Only then is the new value written to the config. Ahead of that exchange, Claude reads the config, presents a grouped map with a one-line summary per value, and asks, "What would you like to adjust?" At the end it tells the user that the next output will carry the change. This workflow is laid out in the `/ip-legal:customize` skill of the ip-legal plugin, in Anthropic's claude-for-legal GitHub repository.